The value `3p` for Claude Desktop's `deploymentMode` key (version 4.16336.0 or later) makes the app use the connection set by the managed source, such as an MDM profile or registry policy. That connection can be an inference provider or bootstrap keys. The sign-in screen then doesn't offer **Or sign in with Claude.ai**. The value depends on a connection being present: if the same managed source sets nothing to connect to, the app opens standard Claude Desktop, where users sign in to claude.ai.